**Q: Web search isn't doing anything on our Amazon Bedrock deployment of Claude Desktop. Did we miss a step? And can we use Claude in Chrome?**

Check whether a web search provider has been set up. In Claude Desktop on third-party (3P), Amazon Bedrock deployments need a web search provider configured before web search works, and the same applies to gateways that do not forward Anthropic server tools. Claude in Chrome has its own condition: it works with Claude Desktop on 3P only in organizations managed from the Enterprise Admin Console. The full set of web and browser features on 3P is the built-in browser, web search, Research and Claude in Chrome.